**Do I need two applies to ship an agent change, one for the agent and one to move its deployment?**

One apply does both if the deployment references the agent's version. The `agent` argument of `anthropic_beta_deployment` names the agent and, optionally, its version:

```hcl
agent = {
  agent = {
    id      = anthropic_beta_agent.reporter.id
    version = anthropic_beta_agent.reporter.version
  }
}
```

Every change to an agent publishes a new version, and the `version` attribute increases with each apply that changes the agent. Written this way, the Anthropic Terraform provider moves the deployment to the new version in that same apply. Without `version`, the deployment stays on its version when the agent gets a new one.